`permissions.blockWritesOutsideWorkingDirectories` (Claude Code v2.1.314 or later) leaves some of Claude Code's own files writable. Examples are plan files, the scratchpad, the `tmp` directory of a background session, and `.md` files in the project's auto memory. Claude Code settings files get the opposite treatment: writes to them are refused inside the working directories too, no matter which directories you add. A settings file is able to lift the block, so edit those files yourself.